**Q: Can an MCP server show the user an actual interface, or is it stuck returning text and data?**

It can, through MCP Apps. MCP Apps is an extension to the Model Context Protocol (MCP) that lets servers deliver interactive user interfaces to hosts. It was proposed in SEP-1865, "MCP Apps - Interactive User Interfaces for MCP", which was created on 2025-11-21 as an Extensions Track proposal and has reached Final status. The proposal follows the extension approach of SEP-1724. Because it is an extension, MCP Apps is optional, and clients and servers must explicitly negotiate it. SEP-1865 records the design as accepted; for authoritative requirements, check the current MCP specification and its changelog.